**An agent loop that tidies its own transcript**

To keep things neat, a long-running coding agent on Claude Opus 5.6 rewords one of its early turns before making the next call. The same call also passes back the blocks of model thinking that came with previous responses. The reply may be a 400 error. What exposes the agent to the failure is the combination of altered earlier turns and returned thinking blocks, so the rewording step is worth inspecting when such an error shows up on `claude-opus-5-6`.